**Require human review of every message that uses personal connectors**

**Require human review of every message that uses personal connectors** is a Claude Tag switch an admin can turn on, on the Enterprise plan only. Personal connectors are members' own claude.ai connectors used in Slack. With the switch on, Claude holds every result for the requester's review, not only those the sensitive-content check flags. The approval prompt then drops **Allow**, and the Slack **Home** tab drops **Auto mode**. With the switch off, and on the Team plan, which lacks it, each member's own choice decides which results Claude holds.